# Worked example: reading a memory tool trace turn by turn

Claude's memory tool (`memory_20250818`) lets Claude read and edit files under `/memories`. The trace below comes from the second session of the Python tutorial "Memory & context management with Claude Sonnet 4.6" in the Claude Cookbook (May 22, 2025). It is a new conversation in which Claude Sonnet 4.6 is asked to review an API client, with the loop limited by `max_turns=5`.

```text
🔄 Turn 1:
  🔧 Memory tool: view /memories
  ✓ Result: Directory: /memories
- review.md

🔄 Turn 2:
  🔧 Memory tool: view /memories/review.md
  ✓ Result:    1: # Code Review: Multi-threaded Web Scraper
   2: 
   3: ## Issue
   4: Revi...

🔄 Turn 3:
  🔧 Memory tool: str_replace /memories/review.md
  ✓ Result: File /memories/review.md has been edited successfully
```

**Turn 1** is discovery. Given a directory path, `view` lists what the directory holds, and Claude learns that `review.md` exists.

**Turn 2** uses the same command on a file path, which returns numbered lines of content. The heading shows that these are notes saved during the earlier web scraper review. Claude Sonnet 4.6 read them ahead of any review of the new code.

**Turn 3** is an update. `str_replace` edits a memory file that already exists, and the confirmation message names the edited path. The file is the one that the first session also edited.

**Turns 4 and 5** hold the answer. The written review arrived on turn 4, along with another `str_replace` on `/memories/review.md`, and the corrected code came on turn 5.

In total, the three opening turns went solely to memory calls, which left two turns for text addressed to the user.